A large widget that displays less content in bigger type on an iPhone or iPad is adapting to an accessibility text size. Any text setting above the default enlarges widget text where space allows. For colors that are difficult to distinguish, the remedy is a request to Claude for added words or symbols. Both points apply to the custom Home Screen widgets that Claude makes in Claude for iOS, in beta on Pro, Max, and Ultra.